**Two ways to tell which role a Go message has in Claude API SDK v2**

Comparing a role field to a constant no longer works after moving Go code to SDK v2 (API version `2026-10-21`): the types `MessageParamRole` and `BetaMessageParamRole` and their constants don't exist there. One replacement is a nil check on the union field for the role:

```go
// v1
if message.Role == anthropic.MessageParamRoleUser {
	blocks = message.Content
}

// v2
if message.OfUser != nil {
	blocks = message.OfUser.Content
}
```

When the role is wanted as text, the other replacement yields a `*string` that is `nil` if no field is set. That method is `message.GetRole()`.